**Adding memory to our per-session containers: do we have to drop the `ant` CLI everywhere?**

Only inside the container. For self-hosted Claude Managed Agents with one sandbox per session, the host can keep claiming work with `ant beta:worker poll --on-work`, or with the SDK poller if you prefer. The change is in the per-session image: `ant beta:worker run` doesn't mount memory stores, so build the image around the SDK worker instead.

Its entrypoint constructs `EnvironmentWorker` and calls `handle_item()`, which services one work item that is already claimed. In Python:

```python
await EnvironmentWorker(client, workdir="/workspace").handle_item()
```

TypeScript uses `handleItem()` and Go uses `HandleItem()`. Those three are the only SDKs that mount stores. Wire SIGTERM and SIGINT to cancellation in the entrypoint as well, so a stopped container still uploads.